**The eval trustworthiness check before round one**

The trustworthiness check is a prerequisite for hill-climbing a Claude-powered app, that is, iterating on the app to move a fixed eval's score. It proves two things before the first round. One is that the mechanism being tuned is actually wired in. The other is that the headline number recomputes from the raw per-case results. Skipping it risks tuning against a disconnected mechanism or a mis-aggregated number, which improves an artifact and ships nothing.